**`ui.*` event hooks without `plugin` in Claude Code mods**

`ui.press`, `ui.input`, `ui.select`, and `ui.focus` hooks in a Claude Code mod don't run for other mods' controls unless the matcher, the filter object passed to `on`, includes `plugin`. A `ui.render` hook without `plugin` likewise skips other mods' panes and their rows above the prompt. This holds since Claude Code v2.1.323; before that version, a hook with no `plugin` ran for every mod. In this JavaScript, `hook` is the handler function:

```javascript
on('ui.press', hook)                           // not run for other mods' controls
on('ui.input', { plugin: 'other-mod' }, hook)  // runs for other-mod
```